**Do I redo the whole forward proxy setup to refresh my images?**

*Dreading this a bit. Getting the Claude Enterprise MCP tunnel stack working behind our forward proxy took a while, and now the custom images need rebuilding.*

No, the job is smaller than that. Repeat only the five steps that add the forward proxy's CA to the images. Pinning the digests is one part of those steps, so don't stop after the build.

You repeat them at three times: ahead of each upgrade, building on the new release; before the forward proxy's CA changes, with the old and new certificates in `forward-proxy-ca.crt`; and after it changes, with the new certificate alone. In both CA rounds, apply the change once the digests are pinned.